**What Claude in Chrome produces from several analytics tools**

Claude in Chrome can compile metrics from more than one analytics tool into a single summary. In one example, a "User Growth" section labelled with Amplitude as its source shows weekly active users (WAU) across four weeks with week-over-week changes, while a "Feature Engagement" section labelled Mixpanel covers dashboard adoption, onboarding conversion and top events. A short written recap for the team update closes the summary. Users on any paid plan have access to the extension.